**Cancelling one occurrence or emailing a cancellation in Zoom**

Sometimes only one occurrence of a recurring Zoom meeting should be cancelled, and sometimes a deletion should come with a cancellation email. The meeting-lifecycle example in the partner-built Zoom plugin handles both cases through optional query parameters on the DELETE request: `occurrence_id` for the single occurrence and `schedule_for_reminder` for the email. Neither is required. The example's `deleteMeeting` function appends a query string only when at least one of them was set:

```javascript
const url = `https://api.zoom.us/v2/meetings/${meetingId}${params.toString() ? '?' + params.toString() : ''}`;
```